**Quick one: async tools on a self-hosted Claude Managed Agents server. Script or direct calls? And does the backend matter?**

Direct calls. On your server, an agent with async tools makes each tool call itself instead of writing a script, so don't expect a script to appear when you watch the session.

The backend does matter in two setups. If your server sends model calls through a model gateway, or if it uses Amazon Bedrock in AWS GovCloud, create your sessions without async tools. Confirm which inference setup your server runs on before you include async tools in a session.